# Checklist: before anyone on the team calls Claude Managed Agents

Claude Managed Agents is in beta, and a first app on it starts with an Anthropic SDK in the project. Work through this list for each repository.

**1. Add the SDK with the project's own package tool.**

- [ ] Python: `pip install anthropic`
- [ ] TypeScript: `npm install @anthropic-ai/sdk`
- [ ] Ruby: `bundle add anthropic`
- [ ] PHP: `composer require "anthropic-ai/sdk" "guzzlehttp/guzzle:^7"`, a single command that brings Guzzle 7 along
- [ ] Go: `go get github.com/anthropics/anthropic-sdk-go/v2`
- [ ] C#: `dotnet add package Anthropic`
- [ ] Rust: `cargo add anthropic`, followed by `cargo add tokio --features macros,rt-multi-thread`
- [ ] Java: declare the dependency in the build file, as in item 2

**2. For Java, match the build system.** The quickstart pins version `3.27.0`. A Gradle build needs one line:

```kotlin
implementation("com.anthropic:anthropic-java:3.27.0")
```

A Maven build spells out the same coordinates:

```xml
<dependency>
    <groupId>com.anthropic</groupId>
    <artifactId>anthropic-java</artifactId>
    <version>3.27.0</version>
</dependency>
```

**3. Confirm that the team can name the four things it will build next.**

- [ ] An *agent*, which fixes the model, the system prompt and the tools.
- [ ] An *environment*, which describes the sandbox where the agent runs.
- [ ] A *session*, which is a running instance of the agent and refers to the agent and the environment by their IDs.
- [ ] A message sent to that session while its *events*, the messages that pass between the application and the agent, stream back.

**4. Check the platform.** The quickstart examples target the Claude API. Teams on Claude Platform on AWS or on Claude Models on Google Cloud (Anthropic managed) follow that platform's setup steps and adapt the examples.